At a farming cooperative on Claude Enterprise, a developer counts the requests his screening service gets and expects one tool review per Claude response that uses tools. The numbers never line up. Extra reviews appear when Claude runs code that fetches crop prices, and a few responses seem to produce none.

Both patterns are normal for Inference hooks, the Claude Enterprise feature that sends signed requests to an organization's AI security server for an allow or deny verdict. Code that Claude runs in the code execution tool can make tool calls of its own. Anthropic sends those in separate tool call frames before they run, so the server can judge them in advance.

The gaps have a different cause. Some tool calls might be left out of tool call frames, and a response containing only such calls produces no tool call frame at all. His monitoring shouldn't assume a one-to-one match.